Before launch, a developer at a ski resort draws up an access table for the agent that posts lift and snow updates. One row reads "snow-report service: this workspace only", and he wants to know which setting produces that row.

The resort uses Claude Managed Agents, which is in beta, through Claude Models on Google Cloud (Anthropic managed). On this platform, Google Cloud IAM (Google Cloud's identity and access management) controls access, so the answer lies in IAM roles. The row cannot be filled in as written, though, because an IAM role applies to every workspace in the Google Cloud project. If the project also contains a workspace for the resort's lift-pass pricing agent, a role granted to the snow-report service reaches that workspace as well. The table should be drawn per project, and a workload or vault with a different trust level should go into a separate Google Cloud project.